**Q: My understanding is that `/add-commerce-flow` handles a single flow per run and also writes some evals for it. Correct?**

Yes. In the commerce-builder plugin for Claude Code, from Anthropic's anthropics/commerce-agents repository, `/add-commerce-flow <flow>` adds one shopping or merchant flow to an existing agent. It does three things for that flow: it copies the flow's skill, wires the tools the skill calls, and authors the flow's first eval cases. The plugin's README has you run it for each flow in your v1 index. The full eval suite comes from a different command, `/author-commerce-evals`.